A veteran underwriter keeps hearing a new label for AI in meetings and suspects it is another name for the chatbot he already uses. He asks a colleague what the difference is and why his industry cares.

The term is agentic AI, and Anthropic's guide "Claude for the financial industry" defines it briefly: "systems that act on the work, not just answer questions about it." The distinction lies in doing. A tool that replies to a question about a file is answering, while an agentic system acts on the work itself.

The guide also places the interest in a longer pattern. Across trading, underwriting, lending and advising, Anthropic says, the financial industry has historically been fast to adopt any technology that offers an edge in research and productivity. In Anthropic's view, the technology offering that edge today is agentic AI, and underwriting is one of the four fields it names.